**Troubleshooting: a tool is hard to find or add as a Claude connector**

*Symptom:* You want to connect a tool to Claude with a connector, the link that lets Claude reach an outside application, but you cannot find the tool or add it.

**The tool may be listed under another name.** Anthropic's connectors directory lists connectors, not individual applications, and a single entry can cover several related tools. Jira and Confluence show how this works: the Atlassian connector reaches both, so look for Atlassian instead of either app's name.

**Your search may need narrowing.** The directory is searchable and can be filtered by category or type. It includes web connectors, for cloud services, and desktop extensions, which run locally through the Claude Desktop app.

**Your organization may not have added it.** On Team and Enterprise plans, an organization Owner must add a web connector for the organization first. Once that is done, the usual steps apply: find the connector in the directory or through + > Connectors in a chat, click Connect, sign in on the service's login page with your existing credentials, then review and authorize the requested permissions. Confirm the result by asking Claude, "Can you access my [tool name]?"

**The tool may have no entry at all.** In that case, you may be able to add it as a custom connector, either one you find or one you build. Apply the caution you would use with Skills, and install connectors only from trusted sources.